**My loop counts `page` up as 1, 2, 3 when listing Claude Files API uploads, like most REST APIs I've used. Is that how it's meant to work?**

The `page` parameter here takes a cursor, not a counter. A cursor is a value the API hands you to mark where the following results begin. Each response from the Claude Files API list endpoint has a `next_page` field, and you send that value back as `page` in the next request.

Rewrite the loop so the first request omits `page` and every later request reuses the previous `next_page`. With the Python SDK, `client.files.list()` returns the first page, and the SDK's auto-pagination helpers fetch the remaining pages, so you don't have to pass cursors yourself.